A solo developer of a bakery recipe-costing app avoids extra dependencies and wonders whether starting a customer's billing approval needs another Python package. No SDK covers `auth.claude.com`, so Linked billing, in the Claude Platform OAuth beta, sends its pushed authorization request over plain HTTP. The `httpx2` client comes with the Anthropic SDK. The code posts the approval's details, checks `response.is_success`, reads `request_uri` from the JSON and builds the URL for the browser redirect. Here `body` is the dict of request fields: client ID, client assertion, user profile ID, scope, redirect URI, `state`, code challenge and the rest.

```python
from urllib.parse import urlencode

import httpx2  # comes with the Anthropic SDK

response = httpx2.post("https://auth.claude.com/v1/oauth/par", json=body, timeout=10)
if not response.is_success:
    raise RuntimeError(f"Request failed: {response.status_code} {response.text}")

query = {"client_id": CLIENT_ID, "request_uri": response.json()["request_uri"]}
approval_url = f"https://auth.claude.com/oauth/authorize?{urlencode(query)}"
```

Run it afresh on each click, since a `request_uri` works once.